Comparing two exports side by side, a data analyst at a university finds that a setting listed for one organization is simply missing for the other. Both exports came from the Claude Compliance API's effective organization settings endpoint, `GET /v1/compliance/organizations/{organization_id}/settings`. The gap can be expected behavior. When an organization's administrators cannot change a setting, the response leaves it out of the `settings` list. Two examples of this are a setting controlled by Anthropic policy and a setting that is not available to that organization. One group is exempt from the rule: settings that report a compliance arrangement with Anthropic, such as the HIPAA compliance and Access Transparency settings, which are always included. Her comparison should therefore allow the two lists to differ in length.